Agency-specific portals are one of the federal contracting channels listed by the grant-rfp-writer skill in Anthropic's Small Business plugin. According to the skill's `opportunity_sources.md` reference, several agencies post outside or ahead of SAM.gov, the central federal contract opportunity system. The reference therefore says these portals are worth checking directly for the two or three agencies that matter to the organization.